*Could someone give me the skeleton of one streamed turn in Claude Managed Agents, call by call? Go. I know the pieces but keep shuffling them.*

Five steps, in this sequence: `StreamEvents`, `defer stream.Close()`, `Events.Send` with the user message, the `stream.Next()` loop, and finally `stream.Err()`. In the sketch, `params` is your `anthropic.BetaSessionEventSendParams` holding the message:

```go
stream := client.Beta.Sessions.Events.StreamEvents(ctx, session.ID, anthropic.BetaSessionEventStreamParams{})
defer stream.Close()

if _, err := client.Beta.Sessions.Events.Send(ctx, session.ID, params); err != nil {
    panic(err)
}
for stream.Next() {
    current := stream.Current()
    _ = current // handle the event; exit when the turn is over
}
if err := stream.Err(); err != nil {
    panic(err)
}
```

The placement that matters most is the stream ahead of the send. A session stream delivers only events that occur after it opens, so anything that happens earlier never comes through it.